The `advisor_tool_result` block has a `content` object whose `type` tells an application what a successful advisor call produced. This block belongs to the advisor tool, the beta Claude Messages API feature that lets an executor model get guidance from an advisor model mid-generation. A `content.type` of `advisor_result` marks plaintext advice, and `advisor_redacted_result` marks encrypted advice. The advisor model decides the variant, so an application that changes advisors partway through a conversation should be ready for both values.

```json
{
  "type": "advisor_tool_result",
  "tool_use_id": "srvtoolu_abc123",
  "content": {
    "type": "advisor_result",
    "text": "Use a channel-based coordination pattern..."
  }
}
```